**Q: I'm new to this. People say Claude can "use my functions" from a Java app. What does that mean in practice?**

The feature is called tool use, and it is available through the Claude API and the Anthropic Java SDK. It brings external tools and functions into the model's responses. When appropriate, the model outputs instructions for calling a tool, parameters included, where it would otherwise have produced plain text.

Your part is to describe each tool with a JSON schema. The model relies on those schemas to decide when a tool applies and how to call it. With a weather tool, for instance, the response can request a call with a location and a temperature unit. Your application then calls the tool and passes the result back to the model.